**Briefing: what is inside the Wix plugin for Claude**

*Subject:* the parts of the Wix plugin in the Claude marketplace, and the role of each, as described in its listing.

*Skills.* There are 16 of them, each specialized. Their combined scope is the full Wix CLI development workflow, running from dashboard extensions and backend APIs to site widgets, service plugins and CMS data collections.

*Orchestrator.* The plugin includes an orchestrator skill that directs a development task. Given a use case, it automatically works out the right extension type. It then spawns sub-agents to do the implementation, and it validates what comes back. The choice of extension type is therefore made by the orchestrator from the developer's description of the feature.

*MCP server.* The plugin ships with its own built-in MCP server, the component that connects to Wix's platform. That connection supports three kinds of operation: direct site management, eCommerce and CMS.

*Options for site owners.* The listing also addresses people who use the plugin to make a website. It says they can connect a custom domain to the site and manage everything in one place. For changes to the site it gives a choice between the user's AI agent and the Wix Harmony editor, where further AI tools and drag and drop are available.